**Download limits for a `url` marketplace source in Claude Code**

A `url` marketplace source has Claude Code download `marketplace.json` from your server. The download fails if the file is larger than 5 MiB or the server takes more than 10 seconds to respond. Redirects to a different origin are restricted: the target must use `https://` and can't be a loopback, link-local or cloud-metadata host. As a result, a redirect from `https://` to `http://` fails.